**Avoiding restarts after moving health checks to loopback**

Kubernetes restarts containers that fail their liveness probe, and a probe arriving over the network fails once the orchestrator of a Claude Code self-hosted environment (public beta; Team and Enterprise plans) serves health on loopback through `--health-host 127.0.0.1`. The fix is to run the check inside the orchestrator's container:

```yaml
livenessProbe:
  exec:
    command: ["curl", "-fsS", "--noproxy", "*", "127.0.0.1:8080/healthz"]
```

Here `8080` is the default of `--health-port`, the image must contain `curl`, and `--noproxy "*"` stops `http_proxy` and similar variables from affecting the request. This is an `exec` probe, used in place of the `httpGet` and `tcpSocket` types.